**Governing Claude Code models on Bedrock, Google Cloud, Foundry, or Claude Platform on AWS**

When Claude Code runs on Amazon Bedrock, Google Cloud's Agent Platform, Microsoft Foundry, or Claude Platform on AWS, the model controls in an organization's Claude Enterprise admin settings have no effect on its sessions. Policy has to arrive as managed settings instead, which override local developer configuration. Each admin control has a counterpart key: to restrict models, set `availableModels`; to choose a default model, set `model`; to put a ceiling on effort, set `maxEffortLevel`.